**Q: I'm nervous about leaving an agent running and coming back to a big bill. Can I cap what one session spends in the Python Claude Agent SDK?**

Set `max_budget_usd`. Version 0.1.6 of the Python Claude Agent SDK added this option to put a maximum spending limit, in US dollars, on an SDK session. When the budget is exceeded, the session automatically terminates, which helps prevent unexpected costs.

```python
from claude_agent_sdk import ClaudeAgentOptions

options = ClaudeAgentOptions(max_budget_usd=5)
```

Here the limit is five dollars. Plan for the termination in your code, because a session that exceeds its budget ends automatically. The option needs SDK version 0.1.6 or later.